**Comparison: the Pyvar Market Risk plugin and its `pyvar-market-risk` skill**

Two similar names appear on one Claude marketplace listing on claude.com. Pyvar Market Risk is the plugin, and `pyvar-market-risk` is a skill included in it. Both descriptions give the same count of 71 market-risk functions, and the skill's text says where it runs them: on the live pyvar.com API.

The plugin's summary and the skill's description cover much of the same ground at different levels of detail.

| Topic | Plugin summary | Skill description |
|---|---|---|
| Value at Risk | VaR | historical, parametric and filtered VaR |
| Expected Shortfall | ES | Expected Shortfall |
| Stress | stress | stress tests |
| Sensitivities | Greeks | Greeks |
| Explaining profit and loss | P&L attribution | P&L attribution |
| Checking forecasts against outcomes | backtesting | Basel backtesting, including traffic light |

Two rows show the largest difference. Where the plugin's summary says only "VaR", the skill's text separates three variants, so an analyst looking for filtered VaR finds it named at the skill level alongside the historical and parametric kinds. Where the summary says "backtesting", the skill's text specifies Basel backtesting and lists the traffic light approach within it.

Beyond these shared topics, the plugin's summary names two further areas among the 71 functions. One is GARCH, a family of volatility models. The other is FRTB SA/IMA, which refers to the standardised approach and the internal models approach of the Fundamental Review of the Trading Book. All of this coverage is as the marketplace listing describes it.